**Handling tool approvals in an overnight Claude Managed Agents job (TypeScript)**

Suppose a session runs at 3 a.m. and nobody is watching. Tool calls may still arrive marked `evaluated_permission === 'ask'`, meaning the server wants an allow or deny decision from the client. The decision comes from `approve()`, a function you write: it can prompt a person or apply a rule of your own, and it should deny when the job is unattended.

```ts
for await (const event of stream) {
  if (
    (event.type === 'agent.tool_use' ||
      event.type === 'agent.mcp_tool_use' ||
      event.type === 'agent.custom_tool_use') &&
    event.evaluated_permission === 'ask'
  ) {
    console.log(event.id, event.evaluation)
    const allowed = await approve(event)
    await client.beta.sessions.events.send(session.id, {
      events: [{
        type: 'user.tool_confirmation',
        tool_use_id: event.id,
        result: allowed ? 'allow' : 'deny',
        ...(allowed ? {} : { deny_message: 'No operator is on duty to approve this call.' }),
      }],
    })
  }
}
```

1. **Identify the call.** Fill `tool_use_id` with the ID of the event you just received, `event.id`, which usually looks like `sevt_...`. An ID of the form `toolu_...` is the wrong value here.
2. **State the decision.** `result` accepts two strings, `'allow'` and `'deny'`.
3. **Explain a refusal.** `deny_message` is optional and goes only with `result: 'deny'`, which is why the code adds it conditionally. The agent receives the text and learns the reason for the denial.
4. **Leave a trail for the morning.** Record `event.evaluation`, including its `type` and `reason_code`. Whatever later parses that record should branch on the values it knows and pass any unrecognized `type` or `reason_code` through instead of failing.